# How to create, share and update an artifact in Claude Code

An artifact is a live web page that Claude Code builds from a session's work. These steps describe the feature as Anthropic launched it on June 18, 2026.

**1. Check that you have access.** At launch, artifacts was in beta for Claude Team and Enterprise organizations. It was available from the Claude Code CLI and the desktop app, and the pages were viewable in any browser.

**2. Ask for the page.** Request an artifact by name, or simply ask the session for something visual. One of Anthropic's sample requests is: "Make an artifact walking through this PR — the diff, the reasoning, and what I tested." Claude Code builds the page and gives you a link.

**3. Open the link.** It works in your browser or in the desktop app.

**4. Share it when you are ready.** A new artifact is private to its author by default. Use the page header to share it with teammates and your organization. Only authenticated members of your organization can view it, and an artifact cannot be made public.

**5. Keep working.** Updates publish to the same URL automatically, so the link you shared remains the one to use. When Claude Code updates the artifact, a page that is already open refreshes in place, and teammates see the change the moment it is published.

**6. Go back if you need to.** Each publish becomes a new version at that link. Version history lets you restore at any time.

**7. Find it later.** A gallery lets you browse and manage all the artifacts you have made.